A Skill can package a sales preparation workflow in Claude so that it is reusable. To make one, the salesperson instructs Claude to create a skill based on their preferred process, including how CRM data should be pulled, analyzed and formatted. From then on, every request for a sales prep artifact (the summary a rep reviews before a call) leads Claude to carry out the research and analysis automatically using new data.